`read_only` and `read_write` are the values that clients of self-hosted Claude Managed Agents should send for a memory store's `access`. Numbers are unsafe across an upgrade, because releases after 0.16.0 swapped what they mean. A client that keeps sending the same number receives the other permission, and no error signals the change. Search client code for numeric `access` values when upgrading from 0.16.0 or earlier and replace each with the matching string.